**Why `end_turn` appears mid-call, and what to do next**

An `end_turn` response during a running async tool call is ordinary behavior on the Claude API. (An async call is a custom tool call whose first result was marked `running`.) Claude may end its turn to report on one call while a second keeps going, or to answer the user. The work isn't over. Because Claude didn't call the `wait` tool, the application has no wait call to answer, and it simply waits until one of the running calls has a result to send.